**Q: I'm brand new to all this. Can I jump straight into the creative AI Fluency course, or is there something I should take first?**

Take "AI Fluency: Framework & Foundations" first if you want the deeper understanding. The Claude Academy course "AI Fluency for creative work" builds on that earlier course and touches the foundational concepts only lightly. What the creative course adds is an adaptation for makers, whose collaboration with AI raises its own considerations around authorship, distinctiveness, and the relationship with an audience. For someone new, the recommended order is the foundations course, then the creative one.